**Giving a Claude agent team real tools**

Out of the box, the team in the Claude Cookbook's Python recipe on multi-agent latency pressure and budgets has no task tools and relies on what its model, `claude-fable-5-1` by default, already knows. Adding a tool takes a definition, shared by all agents, and an async handler that receives the caller's name ("lead", "helper2") and the input and returns a string. Definitions go in `TASK_TOOLS`; handlers come from `make_task_handlers(hub)`, built anew per run. Here `tool` is the recipe's definition helper, and `records` stands for your own code:

```python
TASK_TOOLS = [
    tool(
        "lookup_record",
        "Look up one record by its key in the records system. Takes a few seconds.",
        {"key": {"type": "string"}},
        ["key"],
    )
]

def make_task_handlers(hub: Hub) -> dict:
    async def lookup_record(agent: str, args: dict) -> str:
        return await records.get(args["key"])

    return {"lookup_record": lookup_record}
```